Platform status for effort, the parameter that trades Claude's response thoroughness against token efficiency, is stable everywhere it is offered. The platforms are the Claude API, Amazon Bedrock, Amazon Bedrock (bedrock-runtime), Claude Platform on AWS, Claude Models on Google Cloud (Anthropic managed), Claude Models on Google Cloud (Google managed) and Microsoft Foundry. Effort is also eligible for zero data retention (ZDR), with the exception that restrictions apply to Covered Models.